An engineer at an online game studio builds a dashboard for the people who review messages from its character-dialogue tool. Reviewers keep asking, "Did Anthropic actually get my answer?" He wants a green check mark that he can trust.

The value for it lives in the Safety Case file. In Enterprise Frontier Safeguards (beta), a Safety Case is a request from Anthropic to investigate a set of messages, written as JSON to the team's Case bucket, under `review-cases/` in Amazon S3. After the team writes a valid response file and Anthropic reads it, `status.type` becomes `closed`.

He should then read `status.reason`. When `status.reason.type` equals `responded`, Anthropic is confirming receipt of the team's response, and the dashboard can show the check mark. A `null` reason needs its own display state, since `status.reason` can be `null` even when Anthropic holds the response.